A bug is affecting some of Omar's customers, the fix isn't out yet, and his team has found a way around it. As product support manager, he needs one public page that shows where things stand.

Anthropic's knowledge-work-plugins repository has a customer-support plugin whose `/kb-article` skill includes a known issue template, meant to document a known bug or limitation with a workaround:

```
# [Known Issue]: [Brief description]

**Status:** [Investigating / Workaround Available / Fix In Progress / Resolved]
**Affected:** [Who/what is affected]
**Last updated:** [Date]

## Symptoms
[What users experience]

## Workaround
[Steps to work around the issue, or "No workaround available"]

## Fix Timeline
[Expected fix date or current status]

## Updates
- [Date]: [Update]
```

Status takes one of four values: Investigating, Workaround Available, Fix In Progress or Resolved. Omar states who is affected and the last-updated date, then fills in Symptoms, Workaround, Fix Timeline and dated Updates.